**Q: Am I right that Anthropic's prior-auth-review-skill has a checklist it has to pass before it calls a review finished?**

You are. The skill, in the anthropics/healthcare repository, has Claude verify four quality checks before completing the prior authorization workflow:

- All required waypoint files created
- Decision has clear rationale documented
- All required fields populated
- Output files generated successfully

The waypoint files are the JSON records that each stage writes, `waypoints/assessment.json` from Subskill 1 and `waypoints/decision.json` from Subskill 2. The provider notification is written to `outputs/notification_letter.txt`.